Claude Haiku 3.5 left the Claude API ahead of its predecessor. Anthropic deprecated `claude-3-5-haiku-20241022` on December 19, 2025 and retired it on February 19, 2026. The older Claude Haiku 3, `claude-3-haiku-20240307`, was deprecated on that same February 19 and stayed functional until its retirement on April 20, 2026. Requests to either ID now fail, and `claude-haiku-4-5-20251001` is the recommended replacement for both.